**`claude_user_settings_updated`**

The Compliance API activity type `claude_user_settings_updated` records a user updating their personal settings. Only changes to these settings are recorded, though older events may also list others:

- `account_advisor_memory_enabled`
- `analysis_tool_enabled`
- `artifacts_enabled`
- `claude_code_pr_steward_enabled`
- `claude_code_pr_steward_instructions`
- `claude_code_workflows_enabled`
- `cli_op_permissions_enabled`
- `conversation_preferences`
- `cowork_global_instructions`
- `enabled_saffron` (memory, when saved for one organization)
- `google_calendar_integration_enabled`
- `mcp_tools_enabled`
- `past_chat_search_enabled` (when saved for one organization)
- `web_search_enabled`